**Exact Go line for the 300,000-token batch cap**

*Claude Go SDK, Message Batches. What do I set for `max_tokens` up to 300k? Just the code, please.*

Put the beta name in the `Betas` field of `BetaMessageBatchNewParams`:

```go
params := anthropic.BetaMessageBatchNewParams{
    Betas:    []anthropic.AnthropicBeta{"output-300k-2026-03-24"},
    Requests: reqs, // []anthropic.BetaMessageBatchNewParamsRequest
}
batch, err := client.Beta.Messages.Batches.New(ctx, params)
```

Note that the call goes to `client.Beta.Messages.Batches`, the service for batches that need a beta feature. One condition matters before you ship it: `output-300k-2026-03-24` raises the cap to 300,000 only on supported models. Claude Opus 5.6 and Claude Sonnet 5.6 are left out, so a request with `Model: "claude-opus-5-6"` doesn't get the higher cap from this beta.